A nursing educator wants to add AI work to her course but is stuck on a basic choice. Should she grade what students make, how they made it, or what they learned about their own thinking?

Claude Academy's Teaching AI Fluency course gives names to those options. Its lesson "Designing assignments for AI Fluency" presents various assignment types, including three that match her question. Outcome-based assignments focus on products, such as improving AI outputs. Process-based assignments document decision-making, as in annotated chat logs. Reflection-based assignments develop metacognitive awareness, for example through learning journals. She does not have to pick just one: the lesson's "Assignment Architecture" exercise asks educators to consider whether to focus on outcome, process, reflection, or a combination. The exercise ties that choice to the competencies that her rubric emphasizes.